**MCP tunnel: which security layers, and what does each stop?**

Claude Enterprise. Short version, please.

**Answer:** A request through a Claude Enterprise MCP tunnel has three layers of protection:

- **Outbound connection:** The tunnel client opens a TLS connection, authenticated with a connect token. Clients that lack a valid token can't receive your tunnel's requests.
- **TLS session:** Encryption runs from Anthropic through the tunnel to your proxy. Networks and systems in between can't read or alter MCP payloads.
- **OAuth:** Sign-in on every MCP server blocks unauthorized tool use by traffic that has made it as far as the server.

Separately, Anthropic restricts access to the tunnel, and that restriction stops callers on the internet. These layers don't remove every threat; impersonation of your proxy with stolen credentials is one that remains.